**When git details are missing from a Claude Code status line**

In a folder that isn't a git repository, or in a repository with no `origin` remote, Claude Code gives a status line script no repository host, owner or name, since it leaves out `workspace.repo`. Separately, in the main working tree there is no worktree name to show. That name arrives only from inside a linked worktree, the kind created with `git worktree add`, and it is reported as `workspace.git_worktree`.

```bash
jq -r '.workspace.repo.name // empty'
```